Frame drops and tearing are two risks that a Windows developer takes on by rendering Zoom Video SDK video manually. The drops can come from CPU-intensive YUV conversion, and the tearing is an artifact that manual rendering may show. Such an app also carries more code to maintain and runs slower than one using the SDK-rendered Canvas API. The partner-built Zoom plugin (Anthropic's knowledge-work-plugins repository) records these in its Windows Video SDK guide as the disadvantages of the Raw Data Pipe.